**Starting a local MCP server without a reviewer hold**

Running one of the plugin's own files directly, with plain arguments, is how a local MCP server should start in a plugin for the Claude plugin directory. An example is `node ${CLAUDE_PLUGIN_ROOT}/server.js`, in which Claude Code sets the variable to the directory where the plugin is installed. Launching via `npm run`, another package-manager script, or a shell sends the plugin to a reviewer, with the report title **MCP server command wasn’t read**.